The Duende Agent Skills plugin for Claude Code (`duende-skills`) lists six subject areas in its claude.com marketplace entry. They are OAuth/OIDC protocols, IdentityServer, token management, ASP.NET Core authentication and authorization, BFF patterns, and secure identity architecture. The skills and agents that the plugin adds to Claude Code cover these topics as part of Duende development.